To find out whether an application was affected by the Claude API retirement that Anthropic announced on June 15, 2026, check which model ID it calls. Two IDs were retired, and both end in the date suffix `20250514`:

```
claude-opus-4-20250514
claude-sonnet-4-20250514
```

The first string identifies Claude Opus 4, and the second identifies Claude Sonnet 4. Calls to these IDs on the Claude API now fail with an error.